**Diagnosing "it works in staging": the same Claude Fable request, two environments**

When identical code succeeds in one environment and fails in another, compare the platform, the account and the organization settings before rereading the request.

**Is one side on Amazon Bedrock?** Claude Fable 5.2 rejects the older `computer_20251124` computer use tool with a 400 everywhere except Bedrock. Build on `computer_toolset_20260801` instead.

**When did each account first use Claude on that cloud?** On Claude Fable 5.1, editing earlier turns invalidates thinking blocks, a behavior called preserved thinking. On Bedrock and Vertex, the 400 for edited history applies to accounts and projects that first used Claude there on or after August 31, 2026. An older account might or might not see it. The opt-in controls beta covers the Claude API, Claude Platform on AWS, Bedrock and Vertex, and is unconfirmed on Foundry.

**Was a saved conversation copied between accounts or models?** Thinking blocks from Claude Fable 5.2 work only in the producing account or one linked to it, and no earlier-released model reads them. In the other direction, Claude Fable 5.2 reads earlier models' blocks on the Claude API and, where offered, Google Cloud Vertex AI.

**Do the organizations retain data differently?** Zero-data-retention (ZDR) organizations receive `400 invalid_request_error` from Claude Fable 5, Claude Fable 5.1 and Claude Fable 5.2. The latter two are Covered Models, which require 30-day retention. ZDR on Claude Fable 5.1 needs express authorization from Anthropic.

**Does one organization use CMEK (customer-managed encryption keys)?** Claude Fable 5.2 does not offer structured outputs in a CMEK organization.